# Planning Notes: The Last Months of a Claude API Priority Tier Commitment

A team whose Priority Tier contract is nearing its end has decisions to make. Priority Tier is the Claude API service tier whose requests go ahead of all others, and service tiers as a whole are legacy.

**What the date means.** An organization with an existing commitment can keep using Priority Tier through its contract end date. New commitments are no longer available for purchase. If the product still needs guaranteed capacity afterward, the step to take is to contact sales at https://claude.com/contact-sales.

**Spending the remaining capacity well.** Until then, sort Messages API calls by the `service_tier` parameter. Calls sent with `"auto"` use Priority Tier capacity whenever it is available and fall back to the organization's other capacity otherwise. Calls that should not draw on the commitment, such as prompt experiments, belong on `"standard_only"`, which uses standard tier capacity and nothing else.

**Finding each workload a home.** Of Anthropic's three tiers, Priority Tier is restricted to commitment holders, which leaves two to plan around:

- *Standard* is the default and serves both pilots and everyday use cases that are scaling up. An interactive writing assistant goes here.
- *Batch* suits asynchronous workflows that can wait, or that gain from sitting outside normal capacity. A weekly job that summarizes archived meeting notes goes here.

**Action list.** Write down the contract end date, label each workload Standard or Batch, set `"standard_only"` on low-stakes calls now, and open the sales conversation if guaranteed capacity is a requirement.